**The structure of "Introduction to evals" on Claude Academy**

Claude Academy, at academy.claude.com, offers a course called "Introduction to evals". The word "evals" is short for evaluations. The course has three parts, named "Before launch", "After launch" and "Quiz and next steps". The first two parts hold the lessons, and their names divide the subject at the point of launch.

"Before launch" is the larger of the two teaching parts. It has three lessons, which appear in this order:

1. "When to use what model"
2. "Build a minimum viable eval"
3. "Iterate the prompt before you upgrade the model"

Going by these titles, the part begins with model choice, moves to building a first eval, and ends with revising a prompt ahead of a model upgrade.

"After launch" is shorter. Its only lesson is "Evals in production: CI, batch, and drift", which is the one lesson title in the course that mentions production.

Together, the two teaching parts contain four lessons, three of them under "Before launch" and one under "After launch". A learner who follows the listed order reaches the production lesson fourth, directly after "Iterate the prompt before you upgrade the model", and then moves on to the closing part, "Quiz and next steps".